**Q: Claude Platform on AWS plus Terraform. Which provider arguments, and do I need an Anthropic API key?**

**A:** Set four arguments in the Anthropic Terraform provider (`anthropics/anthropic`, in beta), shown here filled from variables you declare:

```hcl
provider "anthropic" {
  platform       = "aws"
  aws_region     = var.aws_region
  aws_account_id = var.aws_account_id
  workspace_id   = var.workspace_id
}
```

No Claude API key is involved, because on Claude Platform on AWS the provider uses AWS credentials instead of Claude API credentials. Omit `organization_id` and `profile`, since both are refused on this platform. Fewer resources are available than on the Claude API, so check Anthropic's Terraform provider docs for the ones you need. Claude Managed Agents on Amazon Bedrock is configured separately, with `platform = "bedrock"`.